**The `connector_request_requester` object type**

`connector_request_requester` is the value of the `type` field on each entry in the `data` array returned by List Connector Request Requesters, the Claude API endpoint that lists the members who asked for one directory connector. The value is fixed: pending, approved and denied requests all carry it.

```json
"type": "connector_request_requester"
```

The endpoint is part of the Connectors API, a beta that requires the header `anthropic-beta: ce-connectors-2026-09-16`. Only Claude Enterprise organizations can use it, and not those with HIPAA readiness enabled.